**Twenty test calls on a new Claude model/effort/thinking setup all looked great. Is that enough to say it passes quality?**

No. In a latency search on the Claude API, where many changes are weighed on an eval, that small check has a narrower job. Each configuration (one combination of model, effort and thinking setting) other than your current baseline gets about twenty requests, spread over your task types, to confirm that the API accepts it. Read three things from those requests: acceptance, tokens and seconds. That is what you price the configuration from when planning the budget. Quality is judged afterward, when the configuration runs over eval tasks alongside the baseline. Keep the twenty requests spread across task types rather than drawing them all from one.